**From pixel measurements to CSS values**

Each scalable measurement of the Claude button in Claude Platform OAuth (beta) can be found in its CSS by looking for the pixel count that applies at 14-pixel text.

| Measurement | Declaration |
| --- | --- |
| 40-pixel height | `min-height: calc(40em / 14)` |
| 8- and 12-pixel padding | `padding: calc(8em / 14) calc(12em / 14)` |
| 10 pixels from logo to words | `gap: calc(10em / 14)` |
| 8-pixel corners | `border-radius: calc(8em / 14)` |
| 20-pixel logo | `width` and `height` of `calc(20em / 14)` |

The shared form is `calc(Nem / 14)`, where N is that pixel count.